Mateo is setting up a fresh Next.js project for a chess club's remote coaching sessions. Before writing anything, he wants to know which file should hold the code that signs users in to a call, which should show the call, and where his two credentials belong.

The Zoom plugin for Claude, found in Anthropic's knowledge-work-plugins repository, gives this App Router layout for the Zoom Video SDK:

```
app/
├── api/
│   └── signature/
│       └── route.ts      # Server-side JWT generation
├── video/
│   └── page.tsx          # Video call component
├── layout.tsx
└── page.tsx

.env.local
├── ZOOM_SDK_KEY="your-key"
└── ZOOM_SDK_SECRET="your-secret"
```

The JWT, the signed token a user presents when joining a session, is generated on the server in `app/api/signature/route.ts`. The call itself lives in `app/video/page.tsx`. Mateo's `ZOOM_SDK_KEY` and `ZOOM_SDK_SECRET` go in `.env.local`, and the signature route reads them through `process.env`.